A new accountant at a company on a Claude Team plan gets a message from his manager: "Install our ledger tool for Claude. It's already uploaded." He has no file and no link, so he doesn't know where to start.

The tool is a desktop extension, a local MCP (Model Context Protocol) server that runs on his computer inside the Claude desktop app. On Team and Enterprise plans, extensions uploaded by the organization appear in the extension directory. He needs to be signed in to claude.ai in the desktop app, and then he follows these steps:

1. Go to **Settings > Desktop app** and select **Manage** next to **Extensions**. If the **Settings** menu has its own **Extensions** row, select that instead.
2. Select **Browse extensions**.
3. Pick the extension the company uploaded.
4. Select **Install**, then confirm.